The `advisor` in Claude Managed Agents (beta), the model that a session's primary thread consults mid-turn, is independent of the roster, meaning the set of subagents a coordinator can delegate to. It works when a roster is present and it works when there is none. It is never listed as an entry in `subagents.predefined_agents`, and never in `workflows.predefined_agents` either.